`loadConfig()` in the TypeScript `@anthropic-ai/sdk` v1, when given no argument, walks the same order that a Claude API client uses with no credential in code: `ANTHROPIC_API_KEY`, `ANTHROPIC_AUTH_TOKEN`, the profile named by `ANTHROPIC_PROFILE`, the workload identity federation variables, then the active profile on disk. When `ANTHROPIC_PROFILE` names a profile that is missing, it throws an `AnthropicError`. A client raises the identical error on its first request. In v0 the missing profile was skipped.